**MCP TypeScript and Python SDKs**

The Model Context Protocol's TypeScript SDK and Python SDK contain MCP server implementation examples. The TypeScript SDK is at github.com/modelcontextprotocol/typescript-sdk, and the Python SDK is at github.com/modelcontextprotocol/python-sdk. The protocol specification is published at modelcontextprotocol.io. All three cover the MCP protocol itself rather than Claude's client, which implements a subset of the specification, so a developer building a Claude connector also checks what Claude supports.